**Q: What's the structure of Claude Code's keybindings.json? Any way to get autocomplete in my editor?**

The file at `~/.claude/keybindings.json` is a JSON object with a `bindings` array. Each block in that array names a `context`, meaning the part of Claude Code where the keys apply, and holds its own `bindings` map from keystrokes to actions.

Two top-level fields are optional. `$schema` takes a JSON Schema URL and gives you editor autocompletion. `$docs` holds a documentation URL.

```json
{
  "$schema": "https://www.schemastore.org/claude-code-keybindings.json",
  "$docs": "https://code.claude.com/docs/en/keybindings",
  "bindings": [
    {
      "context": "Chat",
      "bindings": {
        "ctrl+e": "chat:externalEditor"
      }
    }
  ]
}
```

The name `bindings` appears at two levels: an array of blocks on the outside and a keystroke map inside each block.